**Q: When do extra threads get created in a Claude Managed Agents session? I assumed they all existed from the start.**

They appear at runtime. In Claude Managed Agents (beta), the agent that the session runs reports its activity in the primary thread, which is the session-level event stream. Two things add more session threads as the work proceeds. One is delegation: when that agent hands a task to a subagent, a thread is spawned for the work. The other is a workflow run, meaning a program written by the agent that runs many agents in the background, and such a run creates threads too.

Each session thread is a context-isolated event stream with its own conversation history. To follow the session's own agent, watch the primary thread.